# Troubleshooting: keyboard and screen reader problems in Claude Docs

**VoiceOver says nothing while I type in a doc.** In Chrome versions 150 to 152, and in Claude Desktop, VoiceOver doesn't read text as you type it or move through it in Claude Docs. Use Chrome 153 or later. Safari also works for docs.

**Tab never takes me to the formatting toolbar.** From a doc's text, Tab can't get there. Select text and press Cmd+F6 on a Mac or Ctrl+F6 on Windows. Once you're in, using a formatting button leaves focus in the toolbar, which lets you apply several formats in a row.

**The "Link" or "Comment" button asks me to press a shortcut.** Your screen reader's own cursor reached the toolbar some other way. Some buttons, these two among them, need you to enter the toolbar with Cmd+F6 (Ctrl+F6 on Windows) first.

**Comments respond to different keys in different docs.** Claude Docs has two comment layouts. Margin icons appear when the panel is narrow (usual beside a conversation), when the doc's page width is set to Wide, or when the list of doc tabs beside the text leaves no room. Here Tab steps from icon to icon and Return opens one. Otherwise, in a wider panel, comments sit beside the text: Tab lands on them once, the Down arrow and Up arrow keys move among them, and Return or Space opens one. To reach either layout, press Escape to leave the text and then press Tab. With a comment open, Return puts you in its reply field and Escape closes it.

**I opened version history but can't Tab to it.** This is a current limitation. If the artifact panel, where the doc is displayed, is too narrow to fit version history beside the text, the history opens over the text, and Tab from the doc's toolbar doesn't reach it yet.